**Q: I'm new to health data and saw a "SNOMED CT Terminology" connector for Claude. What is SNOMED CT, and is it actually used much?**

SNOMED CT is a clinical terminology, made up of concepts that each have a code and are arranged in a hierarchy. The marketplace listing for the SNOMED CT Terminology connector calls it "the world's most comprehensive clinical terminology" and says that it is used in electronic health records across more than 80 countries. Both claims come from that listing, which describes a connector built and maintained by SNOMED International, the owners of SNOMED CT.